A cheaper Claude model, one with a lower per-token price on the Claude API, is not free when it fails a task. The failed attempt still bills its tokens. The retry is billed next, and after that comes whatever the failure costs downstream. Added together, these three charges can exceed what a more expensive model would have cost to complete the same task, so the lower token price can produce the higher total.